**Stopping the browser from opening after an artifact publish**

The first time Claude Code publishes an artifact (an interactive page hosted at a private claude.ai URL), two things follow: the page's URL is printed in the session, and a browser opens on the new page. If you would rather not have the browser launch at that moment, there is an environment setting for it. Put `CLAUDE_CODE_ARTIFACT_AUTO_OPEN=0` in your environment and the browser stays closed.